A developer tests a museum audio-guide app by unplugging the network while Claude is midway through describing a painting. The Python backend already handles errors sent inside the stream and has an `anthropic.APIConnectionError` branch, but the app crashes anyway.

Besides error events, which are errors that the API sends within an open stream, a Claude API stream can fail in two other ways. The request can fail before the stream starts. Then the ordinary SDK errors apply, by code, status or connection: for example `anthropic.EnforcedSpendLimitReachedError`, `anthropic.RateLimitError` or `anthropic.APIConnectionError` in the latest Python SDK.

The connection can also drop mid-stream, which is what the test caused. No error event arrives, and the connection branch might not catch the error. The Claude API reference on SDK error types shows what does catch it, and the guidance on error recovery covers continuing the response after a stream fails.